**Design Note: Adding Client ID Metadata Documents to an Existing MCP Server**

**Context.** Our authorization server for the Model Context Protocol (MCP) supports pre-registration and Dynamic Client Registration (DCR, RFC 7591), where clients send their metadata to a registration endpoint just in time. SEP-991 (created 2025-07-07, Final) added a third option, OAuth Client ID Metadata Documents: the client publishes JSON metadata at an HTTPS URL and uses that URL as its `client_id`.

**Why consider it.** DCR is a ratified standard, but SEP-991 points out that developers run into implementation challenges when applying it in an open ecosystem such as MCP, and those challenges motivated the proposal. A DCR server has to manage an unbounded database, handle expiration and trust self-asserted metadata. Metadata documents also cover two policies with one mechanism. Whether we stay open to all clients or restrict which ones can be used, the mechanism is the same, while the alternatives would have both sides implement separate mechanisms for open and protected servers.

**Cost.** SEP-991 admits that MCP authorization is already difficult to implement fully and that another branch could make it more complicated and fractured. Its counterweight is simplicity for authorization server and resource server developers: a clearer basis for trusting redirect URIs and lower operational overhead.

**Rollout.** Adoption can be incremental because the change is fully backward compatible. Clients we pre-registered are unaffected, and our DCR implementation continues as it is. When ready, we advertise support in OAuth metadata with `client_id_metadata_document_supported: true`. Clients can detect support and use another registration method wherever it is absent.

**Before building.** SEP-991 does not reflect protocol changes made after finalization, so we will confirm requirements against the current MCP specification and its changelog.